Puppeteer and the Chrome DevTools Protocol are the pair of technologies through which Claude can be given DevTools abilities in a live Chrome browser. The claim that these abilities amount to full DevTools capabilities is made by the Claude marketplace listing for the plugin involved. That plugin is Chrome DevTools MCP (chrome-devtools-mcp), whose tools cover browser automation, performance profiling, network analysis and debugging.